**A steadier score without writing new cases**

Writing new eval cases is not the only route to a steadier number for a Claude app. Running the existing prompts several times evens out the run-to-run variation in model output, which matters most when cases are few or spare budget exists. This setting is called reps per prompt. Check what each repeat regenerates, though. If the runner produces an artifact a single time and then scores against that same copy in every repeat, the variation between builds is never re-sampled and stays as large as before.